**What's a workspace on Claude Platform actually for? Everything we do runs fine without making any.**

A workspace is a way to organize API usage inside one organization. Your organization already has a default workspace, and additional ones become useful when projects, environments, or teams should be kept apart. Each additional workspace can be assigned its own members, service accounts, Developer API keys, and resource limits. Billing and administration remain centralized at the organization level. For example, a search team and a support-bot team could each get a workspace with separate keys and limits. Every workspace has an ID that starts with `wrkspc_`, for example `wrkspc_01JwQvzr7rXLA5AGx3HKfFUJ`.